**Which headers a memory store deletion lists, by type**

Two optional string headers and one optional array header are defined for deleting a memory store through the beta Claude API call `DELETE /v1/memory_stores/{memory_store_id}`. The array one holds `AnthropicBeta` values and is called `anthropic-beta`. The two strings are `anthropic-version` and `anthropic-workspace-id`. Whatever headers accompany it, the request irreversibly removes the store along with every memory and memory version inside it.